**Forty open deals and no idea where to start**

Priya, an account executive selling medical office furniture, opens her week with forty active deals. She cannot tell which deserve attention first, which are quietly going stale, or what she should actually do by Friday.

The `/pipeline-review` skill in the Sales plugin for Claude Cowork answers those three questions. It analyzes pipeline health: it prioritizes deals, flags risks and produces a weekly action plan.

Priya adds the Sales plugin, points Cowork at a folder that holds her pipeline export, and runs the skill:

```
/pipeline-review
```

The skill comes already structured to score opportunities and call out risk. If her admin manages plugins and Sales isn't available yet, she can skip it and ask Cowork for the pipeline review in an ordinary prompt.